**Who does what: the ip-legal takedown skill compared with the people using it**

Anthropic's claude-for-legal repository includes an ip-legal plugin whose `/ip-legal:takedown` skill drafts DMCA takedown notices, triages received ones and drafts counter-notices. The skill states limits on its own role, and each limit leaves a task with a person.

| Task | What the skill tells Claude to do | What is left to others |
|---|---|---|
| Getting a notice to the service provider | Draft it and note the expected intake path | The user submits through the provider's designated channel |
| Choosing the provider's intake form | Leave the choice alone and never auto-submit | The user picks the form |
| Fair use | Walk the four factors and flag them | An attorney decides whether to proceed |
| Legal citations | Invent none, tag each cite by source and flag it | The cites still need verification |
| Regimes outside the US | Flag the matter and route it | The matter is handled outside this skill |

The fair-use row reflects how the skill regards that question. In its words, fair use is "the paradigmatic uncertain call," and sending either a takedown or a counter-notice on an assumption is "a one-way door."

On citations, the stated rule is "no silent supplement," alongside the source tags and verification flags on every cite that is included.

The last row follows from the scope of the statute. The DMCA is US-specific, so the skill does not handle the EU DSA, the UK OSA, the India IT Rules or other non-US regimes.